`skill_name` holds the name of the skill in each row of the Claude API's Get Skill Usage response (`GET /v1/organizations/analytics/skills`, available on a Claude Enterprise plan with the `read:analytics` scope). For user and organization skill types and for plugin-delivered skills, it can be an opaque skill id instead of readable text. `skill_display_name` provides a human-readable name for such rows. Organization-shared skills resolve to a display name, and so do skills delivered by the organization's own plugins, meaning those in its plugin marketplaces and its library.